To see what has changed since you last updated, and to search through it, run `/changelog`; typing `/release-notes`, its earlier name, still works. For signing in and out, use `claude auth login` and `claude auth logout`. Typing `claude login` or `claude logout` now directs you to those commands rather than opening a session. Both changes date from Claude Code 2.1.345.